Helen, a DevOps engineer, usually exempts automation from her GitHub rulesets so that bots don't get blocked. She has just required approvals on the default branch ahead of letting Claude push fixes to pull requests, and habit tells her to exempt Claude as well.

With PR Steward, the feature that makes those pushes, she should do the opposite. When adding branch rules, check the ruleset's bypass list, which names who is exempt from the rules, and keep the Claude GitHub App off it. On GitHub Enterprise Server, the app to keep off is the one that the organization created.

There's a second identity to check when PR Steward runs in a self-hosted environment: the runner's git identity must stay off the bypass list too. Helen's company self-hosts, so she verifies both before turning PR Steward on.